How much of Google should Claude's web console be able to reach? A coffee roaster's administrator asks this while unblocking the developer of a subscription-recommendation tool.

The tool uses Claude Models on Google Cloud (Anthropic managed). When the Claude Console app is allowed in the Google Admin console, **Access to Google data** has three levels:

- **Specific Google data** lets the app request only the scopes the administrator specifies, which must be all of `openid`, `email` and `https://www.googleapis.com/auth/claude.api`.
- **Limited** gives access to unrestricted Google services only. It suits an organization that restricts no Google services.
- **Trusted** opens all Google services, restricted and unrestricted.

The roaster restricts some Google services, so **Limited** isn't its fit and **Specific Google data** is the one to use. **Trusted** is reserved for when neither other level can be used: the Claude Console requests only those three scopes, but **Trusted** doesn't hold it to them.